`view`, `create`, `str_replace` and `insert` are the four commands of the Claude API's text editor tool (`text_editor_20250728`). Claude selects one per call and places it in `tool_use.input.command`, which the application reads to decide what to do. All four take a `path` input. That `path` is untrusted model output, so whichever command arrives, the application resolves the path and verifies that it stays within the project root before executing anything.